**I've worked a credit desk for years. My understanding is that the ICE Data Services plugin for Claude only gives you past corporate bond trades from TRACE. Is that right?**

No, that is too narrow on two counts. According to its Claude marketplace listing, the ICE Data Services plugin lets you query real-time trades as well as historical ones. Its coverage of trades reported to FINRA TRACE also goes beyond corporates and spans three product groups: corporate, agency and securitized products. A question about current trading in an agency bond is therefore in scope, and so is a question about earlier trades in a securitized product. Among the plugin's tools is one named `ids_query_trades`.